**Claude Models on Google Cloud (Google managed): first steps**

Claude Models on Google Cloud (Google managed) is the offering in which Google operates Claude models as part of Google Cloud's Agent Platform. Its getting-started path is to install an SDK and then make your first request. The SDK is the Anthropic SDK for your language, and the client name for this offering contains `Vertex` in every SDK, written in all lowercase in Go. Examples include `AnthropicVertexClient` in C# and `VertexBackend` in Java. Your project needs the Agent Platform API, `aiplatform.googleapis.com`, enabled.